**Sandbox settings in Claude Code's Code Mode**

Sandbox settings in Claude Code cover only part of a Code Mode session. Code Mode is an experimental feature, off by default, in which Claude writes JavaScript that makes tool calls. The sandbox applies to the shell commands that this JavaScript runs. It doesn't apply to the JavaScript itself, and it doesn't apply to the file, web, and MCP tool calls that the JavaScript makes, all of which run outside it. To isolate those parts as well, run Claude Code in a container or virtual machine.